**Anthropic account team: two bucket changes that start there**

Your Anthropic account team is the first contact for two kinds of customer-owned storage change in Enterprise Frontier Safeguards (EFS, in beta). One is moving from an Amazon S3 bucket to a Google Cloud Storage bucket, since Anthropic limits the number of buckets. The other is any change of bucket on Claude Platform on AWS, where you ask before making it.